**Q: A colleague does our Kira uploads. What does the corporate-legal ai-tool-handoff skill produce for her?**

A load request. This skill, in Anthropic's claude-for-legal repository, has Claude check the practice CLAUDE.md for who loads. If Claude is the loader, it generates load instructions. Otherwise it generates a request from this template, which names the virtual data room (VDR) folder and asks for flags only where a target is present:

```markdown
## [Tool] Load Request — [Deal code] — [Category]

**Documents:** [N] docs from VDR folder [path]
**Load to:** [Tool workspace/matter]
**Extraction targets:**
- Change of control / assignment
- Exclusivity
- [etc. per `~/.claude/plugins/config/claude-for-legal/corporate-legal/CLAUDE.md`]

**Filter output:** Flag only where extraction target is present — no need for "no CoC clause found" for every doc.

**Return by:** [date]
```